**`__SYSTEM_PROMPT_DYNAMIC_BOUNDARY__` in `--system-prompt`**

`__SYSTEM_PROMPT_DYNAMIC_BOUNDARY__` is a line that can be placed inside the text passed to Claude Code's `--system-prompt` flag. Version 2.1.334 (December 1, 2026) changed its handling so that the text above the line gets a cache breakpoint of its own. The change applied on Bedrock, Agent Platform, Foundry and gateways, or with experimental betas off.

```
Text here gets its own cache breakpoint.
__SYSTEM_PROMPT_DYNAMIC_BOUNDARY__
The rest of the system prompt.
```